A graphic designer at a research firm needs to sketch where each element sits on the front page of a report that opens coverage of a stock. She wants the full list of blocks and their positions.

The report template in the initiating-coverage skill, part of the equity-research plugin in Anthropic's anthropics/financial-services repository, lays out Page 1 as an Investment Update, which is its name for this institutional front page. The top left holds the rating box and the research analysts' details. The top right holds Figure 1, the stock price performance chart. The main content begins with a gray header bar and continues with 3-4 detailed bullets. The bottom of the page carries a financial and valuation metrics table. Those six blocks make up the template's Page 1 layout.